Getting every permission right on a custom GitHub App for Claude Code Action takes a single click with the pre-configured manifest, which the setup guide recommends as the quickest route. Personal account holders click "Create App for Personal Account", while organizations type their name and click "Create App for Organization". The manifest is then submitted automatically with the required permissions set. These buttons belong to `create-app.html`, the Quick Setup Tool, which is downloaded and opened in a browser.